**The web_fetch tool in the `anthropic_beta_bedrock_agent` data source**

The Anthropic Terraform provider, which is in public beta, includes a data source named `anthropic_beta_bedrock_agent`. It retrieves a Managed Agents agent on Amazon Bedrock by its required `agent_id`. Among the read-only results is the configuration of the agent's web_fetch tool, found at `tools.agent_toolset_20260401.configs.web_fetch`. Two nested blocks in that configuration answer different questions.

The first block, `permission_policy`, is the permission policy for tool execution. It has three nested attributes: `always_allow`, `always_ask` and `auto`. The schema documents no fields inside any of the three.

The second block, `url_sources`, describes which sources contribute URLs that the web_fetch tool may fetch. It also has three nested attributes, one for each kind of source: `client_tool_results`, `server_tool_results` and `user_input`.

```text
tools.agent_toolset_20260401.configs.web_fetch
  permission_policy
    always_allow
    always_ask
    auto
  url_sources
    client_tool_results
    server_tool_results
    user_input
```

Of the three URL sources, `user_input` is the one that does not concern the output of a tool. It states whether URLs that appear in the text of user messages may be fetched. When it has not been set, its value is null, and null allows those URLs. A null `user_input` therefore means that a link written in a user message is eligible for fetching as far as this attribute is concerned.

Both blocks are read-only in the data source, so a Terraform configuration reads them from the agent and does not assign them there.